Three kinds of event choice make an MCP Inspector CLI poll stop with a usage error and exit `1`: a name that is unknown, a type excluded for invalid `x-mcp-header` annotations, and a type with no poll delivery. Argument values are treated more leniently, since valid JSON is parsed and anything else travels as plain text. These rules govern `events/poll` (Events extension, protocol 2026-07-28 and later) and its `--event-arg` flag.

```bash
mcp-inspector --cli https://example.com/mcp --protocol-era modern \
  --method events/poll --event-name deploy.completed \
  --event-arg region=us-west1 --cursor "$CURSOR"
```